**One of my custom tools is slow and keeps running past the turn. How does that square with "all tool results in one user message" on the Claude API?**

If you use async tools, an optional feature for slow custom tools, the rule covers only the first `tool_result` block of each call. When Claude requests several tools in one assistant turn, the first `tool_result` for every one of those calls goes together in a single user message. A call that is still running delivers its later blocks in later messages.

Suppose Claude issues a quick lookup and a long-running async job in the same turn. Your next user message holds the first result block for both. Further blocks from the running job follow afterward. Splitting those first blocks across separate user messages is the formatting mistake that reduces parallel tool use.